**One clean terminal for the whole Compose restart**

Pick a single terminal for restarting a restored self-hosted Claude Managed Agents stack on Docker Compose, since it starts `cma-server` first and the sandboxes later. It must not have `ANTHROPIC_API_KEY`, `ANTHROPIC_AUTH_TOKEN`, or `ANTHROPIC_BASE_URL` set, as Compose hands those to the server, and it needs `COMPOSE_FILE` exported when the stack relies on that export. Before the first start, make sure a retired server API key stays retired by putting its replacement in that release's `.env` as `CMA_SERVER__API_KEY`.